The same 2000x1500 px photo costs 3,888 visual tokens (28×28-pixel patches) at full size on Claude Opus 5.6, but 1,564 on Claude Haiku 4.5 after shrinking to 1269x952 px. A 1920x1080 px image shows a similar split: 2,691 tokens unresized against 1,560 at 1456x819 px. At 3840x2160 px both models downsize, Opus 5.6 to 2576x1449 px (4,784 tokens) and Haiku 4.5 to 1456x819 px (1,560). The gap comes from resolution tiers: high-resolution for Claude 4.7 and later, standard for all other models.